**My understanding is that `modernize-transform` shouldn't leave stuff running in the background when Claude finishes. Is that right?**

Yes. The `modernize-transform` command in Anthropic's Code Modernization plugin sets two rules about this. First, every subagent it spawns, such as the test-engineer that writes the tests, must run in the foreground, and Claude waits for the result: the instruction is to "never end your turn while one is still running". Second, any server or other process that Claude started along the way, for example a legacy app on a local port or a watcher, has to be stopped before it finishes, and Claude must tell you that it stopped them.